**`AskUserQuestion` dialogs and auto-continue**

`AskUserQuestion` dialogs in Claude Code changed their default behavior in version 2.1.200: they no longer auto-continue. Continuing after a period of inactivity became something the user has to opt into. The option is an idle timeout, and it is turned on through this command:

```
/config
```

Without that opt-in, an `AskUserQuestion` dialog does not move on by itself.